Some AI duties may hold whatever risk tier a system falls into: telling users they are interacting with AI, labeling AI-generated content, and notifying people who are subject to automated decisions. Another set can attach to a company that builds a general-purpose or foundation model, including technical documentation, training data transparency, copyright compliance and systemic-risk testing. Claude researches the first group for each applicable regime, and the second only for such builders, when it follows the `aia-generation` impact assessment skill in Anthropic's claude-for-legal repository.